**Finding which MCP tool was called, and on which server**

A developer using the Claude API's MCP connector (beta) may want to see which remote tool ran, which Model Context Protocol server it belongs to, and what arguments it got. The Messages API response reports all three in one content block: the tool under `name`, the server under `server_name`, and the arguments as an object under `input`. The call also has an `id`, such as `mcptoolu_014Q35RayjACSWkSj4X2yov1`. To locate these blocks, look for the `type` value `mcp_tool_use`.